**The Oxylabs Web API Plugin for Claude: An Overview**

Oxylabs Web API is a plugin listed in the Claude marketplace on claude.com. Oxylabs makes it, and it gives Claude three abilities through the company's Web API: live web search, page reading and company lookup.

Each ability has a matching kind of output, according to the marketplace listing. A search produces results for any country. Reading a page produces the full page as clean Markdown, a plain-text format that marks headings, lists and links with simple symbols, and this holds for JavaScript-rendered pages too. A company lookup produces a company profile.

Three items are included in the plugin. One is a connection that carries the same name as the plugin, Oxylabs Web API, and connects to `mcp.oxylabs.io`. The other two are components named `oxylabs-web-api` and `oxylabs-web-research`. Because the names overlap, it helps to keep them apart: "Oxylabs Web API" can mean the plugin, the connection inside it or the underlying Oxylabs service, while the lowercase, hyphenated `oxylabs-web-api` is one of the two components.

The listing also shows a developer tier, and for this plugin the tier is "Verified". In the marketplace's words, "Verified plugins come from developers whose identity Anthropic has verified." The label therefore concerns the identity of the developer, which in this case is Oxylabs.